**Reading the columns of an eval report**

A report produced by the `/claude-api build-eval` workflow, which builds an eval for a Claude-powered application, can carry two kinds of columns. They come from different decisions and answer different questions.

The first kind shows side-channel metrics: per-case measurements such as latency or tool-call count that sit beside output quality. These columns are driven by `perf_fields` in `_state.json`. A metric that was chosen when the eval was set up is listed there and appears in the full report viewer as well as in hillclimb's status table, which is used when the app is improved over repeated rounds. A metric that was not chosen has no column. A missing cost column does not mean that the underlying data is lost, because `perf_fields` decides only what is displayed. `model` and `usage` are recorded for each case in every run, which is why `cost_usd` can be introduced at a later date.

The second kind shows quality. When the app performs classification, the natural measures come from the confusion matrix, the count of true and false positives and negatives. Recall is the share of positive cases that the app caught, and precision is the share of its positive predictions that were right. Specificity is the share of negative cases correctly left alone, and the false-positive rate is the share of negatives wrongly flagged. All four are reported separately, with overall accuracy beside them.

One column per metric exposes how precision, recall and false positives trade against each other. The owner of the app, reading across a row, decides which side of that tradeoff the product needs.